A biotech founder has a folder of separate planning documents on ideas, risks, impact and contingencies, and nothing she could hand to a collaborator as one story. Phase 9 of the Skill 9 Meta-Framework, in the scientific-problem-selection skill of Anthropic's Bio-Research plugin, pulls them together. It is Integration and Synthesis (Skill 8) and takes about 3-5 days.

She reviews all outputs from Skills 1-7 and shapes them into a cohesive narrative. From that narrative come an Integrated Project Plan of 4-6 pages and three communication pieces: a 3-slide presentation, a 1-page summary and a script for a 1-minute elevator pitch. The phase also creates living documents for ongoing use, such as the decision tree and the risk matrix, so those stay in service after the plan is written.